**Exercise with solution: classifying Claude Messages API 429s in TypeScript**

*Exercise.* A job queue calls the Claude Messages API over HTTP and receives a 429 response with error type `rate_limit_error`. Write a function that decides whether to requeue the job or halt the queue.

*Solution.*

```typescript
async function classify429(res: Response) {
  const body = await res.json();
  if (body.error?.details?.error_code === "enforced_spend_limit_reached") {
    return { action: "halt", reason: body.error.message };
  }
  const wait = res.headers.get("retry-after");
  return { action: "requeue", waitSeconds: wait ? Number(wait) : null };
}
```

*Why the error type is not checked.* Two different conditions produce HTTP 429 with `rate_limit_error`. One is an ordinary rate limit, meaning too much traffic in a period of time. The other is the pause that begins when an organization reaches its usage tier's monthly spend cap. On the Messages API, the second case sets `error.details.error_code` to `enforced_spend_limit_reached`, and that value separates the two.

*Why requeueing suits a rate limit.* The Claude API uses the token bucket algorithm, which replenishes capacity continuously up to the maximum limit and does not reset it at fixed intervals. Capacity therefore returns as time passes. When the response includes `retry-after`, the queue should wait that many seconds before trying again.

*Why halting suits the spend cap.* The spend-cap response has no `retry-after` header, and every retry fails until access resumes, including the automatic retries an SDK performs. The function passes `error.message` along because it states when access returns, in wording such as "You will regain access on 2026-09-01 at 00:00 UTC."